**Q: Our vendor's MSA has no price in it. I assume the commercial-legal plugin just estimates a value and carries on with routing?**

It isn't meant to. The `vendor-agreement-review` skill in Anthropic's commercial-legal plugin describes your situation as typical: the MSA (master services agreement) sets the terms, and the Order Form carries the price. When the main agreement states no dollar value, the skill instructs Claude to stop and ask for the annual contract value (ACV) before it runs escalation math or applies any dollar thresholds. The prompt it supplies begins: "The MSA itself doesn't state an annual contract value. The Order Form carries the price." It then cites your escalation threshold and says, "Before I route this, I need the ACV."